Nobody at Oluwaseun's company ever made a choice in the standalone Claude Science app about previously saved work. Now he administers its Enterprise plan, hasn't configured Claude Science in Claude yet, and a geologist asks why she can't add her old projects.

The cause is the default for **Allow members to add previous Claude Science app work**. On Enterprise, until an admin first goes through **Set up**, this setting matches what was chosen in the app, or is off when no choice was made. Inside **Set up** the default flips to on. Oluwaseun can leave it on to let members add work, while an admin who doesn't want imports must turn it off there.

These defaults apply to Enterprise organizations without HIPAA or FERPA compliance, customer-managed encryption keys (CMEK), zero data retention for Claude Code, or a data and compliance configuration that isn't supported yet.